**Q: My understanding is that the beehiiv connector for Claude only touches newsletter posts. Correct?**

No, its stated reach is wider than posts. According to the beehiiv connector's listing in the Claude marketplace, Claude can plug directly into a beehiiv workspace and has access to the user's entire beehiiv ecosystem. The listing spells this out as running "from podcasts and automations to segments, products, monetization data, and more." It says the connection delivers "deeper insights and more tactical support for your business" and suggests using it to streamline operations. Those benefits are the listing's own claims. The published tool names do span several areas, for example `get_automation`, `delete_podcast_episode`, `add_segment_to_newsletter_list` and `duplicate_product`.